**Am I right that Plintify's computo skill for Claude works only from written documents and ignores drawings?**

That's mistaken, since drawings are among the papers it works from. The `computo` skill of the Plintify plugin for Claude gives the method of the computista (quantity surveyor) for writing a computo metrico, the bill of quantities, or a computo metrico estimativo from a project's papers. Plintify's marketplace listing names those papers as relazioni (reports), the capitolato (specifications), elenchi (lists), drawing sheets in PDF and extracted DWG drawings. The last two are drawings, and they appear alongside the written documents.